Music that plays over an intro and drops in volume once speaking starts is one soundtrack edit a user can request from Claude, and stock sound effects are another. Both belong to the background music and sound effects feature of a video and podcast editor in the Claude marketplace. That editor is the Descript plugin.